**Recognizing a well-formed token for the Zoom Windows SDK**

Three parts separated by two periods (`.`), an opening of `eyJ`, and a total of 200-500 characters: this is the shape a developer can check for before authenticating with the Zoom Windows SDK. The partner-built Zoom plugin in Anthropic's knowledge-work-plugins repository gives these traits, in its Windows authentication guide, as the description of a valid Meeting SDK JWT (JSON Web Token).